# Filter, group or sort? Choosing parameters for Get Chat Project Usage

The Claude API endpoint `GET /v1/organizations/analytics/apps/chat/projects` reports activity per chat project for Claude Enterprise organizations, using a key with the `read:analytics` scope. Three sets of query parameters shape the result.

**To narrow the results, use `filter[]`.** Entries take the form `dimension:value`, for example `filter[]=rbac_group_id:{id}`. Repeats within one dimension combine as OR, and entries across dimensions combine as AND. Up to 100 entries are allowed, and a dimension outside this table returns 400.

| Dimension | Accepted value |
|---|---|
| `project_id` | Tagged project id (`claude_proj_...`) |
| `user_id` | Tagged user id (`user_...`) |
| `rbac_group_id` | Tagged id (`rbac_group_...`, as emitted in responses and by the spend-limits API) or a bare group UUID |

Group filters use time-of-usage attribution: a user matches if they held the group at any point during each covered UTC day.

**To split each project into parts, use `group_by[]`.** `group_by[]=user_id` gives a per-member breakdown, and `group_by[]=rbac_group_id` gives one per RBAC group. Those are the only two dimensions, so anything else returns 400, and the list is capped at 100 entries. The requested dimension values appear as extra fields on the rows, which page through `next_page` just as ungrouped rows do.

**To change the direction, use `order`.** The sole sort field is `project_id`, which is the default for `order_by`; any other value returns 400. `order` is `asc` by default for that column, and `desc` reverses it.

**Check the combination.** A request that has `group_by[]`, or a filter on `rbac_group_id` or `user_id`, returns 400 if it also sends `order_by`, or sends `order` without `order_by`. Leave both sort parameters out of such requests.